The backend of a board-game rules explainer glues incoming text fragments together in nested dictionaries, and the code has become hard to follow. It runs on Python with Claude Managed Agents (beta) and has event deltas turned on, so it receives `event_start` and `event_delta` previews of each `agent.message`.

The Python SDK has a helper for this: `accumulate_managed_agents_event`. It takes the previous snapshot and the new event, and folds an `event_start` or `event_delta` into a snapshot shaped like an `agent.message`. The helper manages the content-block `index`, while the developer stores snapshots by event ID:

```python
previews: dict[str, BetaManagedAgentsAgentMessageEvent] = {}

# on each event_delta
preview = accumulate_managed_agents_event(previews.get(event.event_id), event)
```

One flat dictionary replaces the nested ones. A snapshot is provisional: once the buffered `agent.message` arrives, that event takes its place as the record.